To get a credential for listing, creating, getting, updating or deleting service accounts as workspace members in the Claude API, a caller has two routes. A workload identity federation (WIF) rule can supply it, or the caller can run:

```
ant auth login --scope org:admin
```

Presenting an Admin API key in its place is not an option. Either route yields the OAuth access token with the `org:admin` scope that the beta Service Account Workspace Member endpoints require.